An infrastructure team at a game studio ships its own tested build of the secure shell program to every developer. Developers install other copies too, and the team lead is tired of asking people to reorder their search paths so that the right copy wins.

Claude Desktop lets her pin the OpenSSH installation for SSH remote sessions. With Claude Desktop 1.46388.1 or later, she sets `sshClientPath` to the absolute path of the `ssh` program, for example `/opt/studio/bin/ssh` if the team's build lives there. Without the setting, the app runs the first `ssh` on the user's `PATH`. For Windows devices, she should first check which clients can be named in the setting. The path must also be right on every device: if the pinned program is missing, SSH connections fail, and Claude Desktop never runs another `ssh` program in its place.